Many small cheesemakers have web addresses with accented letters, and an importer's catalog tool lists them exactly as typed in a browser. The list worked with the web tools on the Messages API. Creating an agent with the same entries fails.

The two products treat these names differently. The Messages API accepts Unicode entries in `allowed_domains` and `blocked_domains`, although it recommends against them. Claude Managed Agents (beta, header `managed-agents-2026-04-01`) requires ASCII: a domain can contain ASCII letters, digits, hyphens, underscores and dots. A domain that breaks a format rule gets a 400 `invalid_request_error` whose message names the list and the zero-based position, such as `allowed_domains.0`.

The developer converts each internationalized name to its Punycode form, the ASCII spelling that uses `xn--`, and puts that in the list. The rule covers both lists, on `web_search` and `web_fetch` alike.